Before leaving for lunch, Tomás, a computational biologist, gave Claude Code a goal and left a long job running in the background. When he returned, Claude had checked on the job three times and then gone quiet, and he wondered whether something had broken.

Nothing was broken. Claude Code 2.1.246 (August 25, 2026) changed `/goal` so that an idle session starts at most three check-ins on long-running background work per goal. A check-in is Claude looking in on that background work while the person is away. Once the three are used, the session starts no more until the user writes again: the next message allows three more. To have Claude look at his job again, Tomás sends a message in the session, and `/goal` gets a fresh allowance of three check-ins.